**Q: My pull request to Anthropic's TypeScript SDK adds a small public option that I never mentioned in the description. It works fine, so will a reviewer care?**

Yes. REVIEW.md, the review instructions file of anthropic-sdk-typescript, tells reviewers to report as Important any new public name, parameter or option that the PR description does not list. Listing the option in the description addresses that finding.

Two other items on the same Important list are worth checking before you open the PR. A violation of the repository's `CLAUDE.md` file gets reported, and the reviewer is told to quote the rule that was broken. A behavior change that still applies when the PR's feature is switched off gets reported as well.